An individual who keeps hitting the Claude Pro plan's usage limits has two routes to more usage. Moving to the Max plan or the Ultra plan raises the amount of usage above what Pro offers. Staying on Pro is also possible, by enabling usage credits, which allow work with Claude to go on past the included limits.